**Code review: a chunk-and-combine summarizer for subleases**

The change under review adapts `summarize_long_document(text, max_tokens=8192)` from the Python meta-summarization example in the Claude Cookbook guide "Summarization with Claude" (August 7, 2024). Meta-summarization summarizes each chunk of a text and then merges the results.

```python
chunk_summaries = [
    guided_sublease_summary(chunk, model="claude-sonnet-5-5", max_tokens=max_tokens)
    for chunk in chunks
]
# final_summary_prompt is built here
response = client.messages.create(
    model="claude-sonnet-5-5",
    max_tokens=max_tokens,
    system="You are a legal expert that summarizes notes on one document.",
    messages=[{"role": "user", "content": final_summary_prompt}],
)
return get_text(response)
```

**Comment 1, model choice.** This version sends every chunk to Sonnet. The Cookbook example divides the work: `claude-haiku-5-5` writes the interim summaries and `claude-sonnet-5-5` writes only the final one. Please match it:

```python
guided_sublease_summary(chunk, model="claude-haiku-5-5", max_tokens=max_tokens)
```

**Comment 2, per-chunk function.** `guided_sublease_summary`, the guide's sectioned sublease summarizer, is fine here. It is not mandatory, since `basic_summarize` or any other summarization function can fill the slot.

**Comment 3, output cleanup.** The prompt asks Claude to wrap its summary in `<summary></summary>` tags, but nothing removes them. Add `stop_sequences=["</summary>"]` to the `client.messages.create` call, which trims the closing tag. Then drop everything up to and including the opening tag from the text that the guide's `get_text` helper returns:

```python
return get_text(response).split("<summary>", 1)[-1].strip()
```

**Comment 4, downstream parsing.** Code that reads the result should not assume one value per field when several documents are combined. The example's published summary of three subleases gave the space as 15,000-25,000 square feet and the security deposit as $450,000-$787,500, and it named two companies as sublessee.